The executive summary in the aia-generation skill's default AI impact assessment template is two sentences long. They say what the AI does and whether it is okay to deploy. An overall risk rating follows, chosen from four levels:

```markdown
**Overall risk:** 🟢 Low / 🟡 Medium / 🟠 High / 🔴 Very high
```

The skill ships in the ai-governance-legal plugin of the anthropics/claude-for-legal GitHub repository.